Two concerns in the Model Context Protocol's Streamable HTTP transport, connections that stay open for a long time and the ability to resume a stream, prompted a proposal by Jonathan Hefner with a creation date of 2025-10-22. That Standards Track proposal is SEP-1699. Its full title, "Support SSE polling via server-side disconnect", names the approach: the server ends a server-sent events (SSE) connection and the client reconnects later. Because SEP-1699 is kept as a historical record, implementers should check the current MCP specification for later changes.